Three occurrences of the same failure mark the point where, in Anthropic's Claude Code Migration Kit, the fault is assigned to the migration rules rather than to individual cases. Patching instances one by one ends there. Claude instead puts a rulebook amendment in the queue and suggests that the slice be regenerated. The `code-migration` skill calls such a failure a "rule bug" and applies this as a constant behavior throughout the migration.